# Worked example: focus view in Claude Code under tmux `-CC`

Mara wants Claude Code to open with a minimal transcript. Focus view fits: it keeps only her last prompt, one line summarizing the tool calls with diffstats for edits, and the final response. The `viewMode` setting picks the starting view. Its other values are `"default"`, with truncated tool output, and `"verbose"`, with full tool output.

**Step 1: meet the renderer requirement.** In a terminal, focus view works only with the fullscreen renderer, the flicker-free alt-screen one with virtualized scrollback. The `tui` setting chooses between it and `"default"`, the classic main-screen renderer. If Mara leaves `tui` unset, Claude Code selects a renderer for her, so she runs `/tui fullscreen`, which writes the key. She could equally have typed it into any settings file.

**Step 2: set the view.** The two keys together look like this:

```json
{
  "tui": "fullscreen",
  "viewMode": "focus"
}
```

**Step 3: handle tmux.** Mara's sessions run under tmux `-CC`, where Claude Code holds on to the classic renderer unless `CLAUDE_CODE_NO_FLICKER=1` is set. An SSH connection to Windows behaves the same way. She sets the variable, which overrides `tui` for the session and turns fullscreen on.

**Step 4: check for a conflict.** Her environment still contains `CLAUDE_CODE_DISABLE_ALTERNATE_SCREEN=1` from an earlier experiment. With both variables present, Claude Code turns fullscreen off, so she removes that one.

If she later wants the classic renderer for one session without editing her settings, either `CLAUDE_CODE_NO_FLICKER=0` or `CLAUDE_CODE_DISABLE_ALTERNATE_SCREEN=1` provides it.